A C# developer at a small clinic-scheduling firm assumed he could add native video calls to his desktop program the way he adds any other library, and he wonders why it takes extra work. The Zoom plugin in Anthropic's knowledge-work-plugins repository explains this in its guide "SDK Wrappers and GUI Integration." According to the guide, the native Zoom SDKs are written in C++. Using them from another language, or together with a GUI framework, requires either a wrapper or direct integration.

A wrapper is a layer of code between his language and the C++ SDK. For Windows, the guide uses a C++/CLI wrapper that exposes the SDK to C# for WPF, WinForms and .NET apps, so that is his path. For Linux, it lists native C++ for Qt and GTK desktop apps and direct C++ for headless bots and server-side use.